**How a regulatory-legal setup session ends, step by step**

The `/regulatory-legal:cold-start-interview` skill, part of Anthropic's claude-for-legal repository, scripts what Claude should do after it has written the user's practice profile, the config that holds the interview answers. The instructions run in this order.

1. **Offer a capability list.** Claude is to ask whether the user wants to see what the plugin can help with, and on a yes to show a specific, tailored list. The skill gives two reasons: a new user doesn't know what to do first, and doesn't know what the plugin can do. If the user named a concrete first task earlier in the interview, the step is skipped.
2. **Present the watchlist and threshold.** The watchlist names the regulators being followed, and the materiality threshold decides how urgently a development is reported. The scripted line singles out the threshold as "the part to tune — too tight and you miss things, too loose and you stop reading the digests."
3. **Offer to index the policy library now.**
4. **Offer a test feed check**, worded as "Want to see what's happened in the last 30 days as a test?"
5. **Advise connecting a research tool** before the first digest or gap check. With no such tool, every citation is flagged as unverified, and with one, citations are verified against a current database. Cowork users connect it under Settings → Connectors, and Claude Code users authorize it when a skill prompts them.
6. **Explain that every answer can be changed.**
7. **Close with the note that the profile learns.** Output that feels off usually points to a position to tune, and requests such as "change my escalation threshold to Y" have the relevant skill write the change. The skill claims that ten minutes of setup yields a working profile and a month of use yields one that reads as if the user wrote it.